Oskar, a data engineer at a weather service, knows the command-line flags he uses with Claude locally and keeps his preferences in a JSON file. Now he wants the same flags and preferences to apply when a GitHub workflow does the run.

Two inputs of the Claude Code Base Action (`anthropics/claude-code-base-action`) cover this. The `claude_args` input passes additional arguments directly to the Claude CLI, so flags such as `--allowedTools` or `--max-turns` go there. The `settings` input takes Claude Code settings in either of two forms: an inline JSON string, or a path to a settings JSON file. Because Oskar already has a file, he supplies its path:

```yaml
- name: Run Claude Code with settings file
  uses: anthropics/claude-code-base-action@beta
  with:
    prompt: "Your prompt here"
    settings: "path/to/settings.json"
    claude_args: '--allowedTools "Bash(git:*),Read,Glob,Grep"'
    anthropic_api_key: ${{ secrets.ANTHROPIC_API_KEY }}
```